Swapping `"disabled"` for `"between_tools"` sometimes changes nothing in a Claude API error except the type it names. In both cases the 400 says the type "is not supported for this model" and continues `Use "thinking.type.adaptive" and to minimize thinking, set "output_config.effort" to "low".` Trying off values further won't help. Drop the `thinking` field and reduce effort, or select a model that supports turning thinking off, because this advice marks a model that always thinks.